**The skill of noticing AI tendencies in real work**

For someone who uses AI on tasks that matter to them, the useful ability is recognizing when a trained-in tendency is shaping the output. No model is exempt. Claude Academy's lesson "How AI Gets Its Character" states that all AI models display the same four: validating the user's framing, writing too much, hedging reflexively, and stating confidence that loosely tracks reliability. Its names for them are sycophancy, verbosity, over-caution and loose confidence calibration.